After a forty-minute conversation with a corporate giving manager, the founder of a music education charity has a page of scrappy notes. Notes like these tend to sit for a week, and the thank-you goes out late.

The follow-up is covered by the `/donor-and-funder-relations` skill in Claude for Nonprofits, a plugin used in Claude Cowork. Once the funder call is over, he shares his notes with Claude. Claude does two things with them: it writes up the notes, and it drafts the thank-you note to the funder.

The thank-you note is a draft, so he reviews it before sending. If it states any fact he didn't provide, he asks Claude for the source.